# Troubleshooting: a declared MCP App icon doesn't appear in Claude

**Symptom.** Your MCP server declares an icon for its MCP App, an interactive interface shown in a Claude conversation. Claude still displays your listing's logo or the connector's icon, and no error appears.

**Cause.** This is Claude's fallback when none of the declared icons meets its requirements. It reports no error, so you have to check each requirement yourself.

| Check | What Claude requires |
| :- | :- |
| Where the image comes from | `src` holds an inline `data:` URI. Claude doesn't fetch an icon from a URL. An `https:` entry meant for other clients is allowed in the `icons` list, after the inline entry. |
| Image format | The URI starts with `data:image/png;base64,` or `data:image/jpeg;base64,`. An inline SVG entry is removed from `serverInfo`. |
| Dimensions and weight | The icon is 64 to 128 px and under 10 KB. |
| Size of `serverInfo` | It declares one inline icon, and the object as a whole, icons included, stays within about 16,000 characters of JSON. Past that limit, Claude drops all of it. |
| Connector status | The connector has a Verified listing, or it is a custom connector whose address matches no directory listing. |
| Naming | The tool's title omits Claude's name and Anthropic's name, and so does a custom connector's name. |

Two of these failures have nothing to do with the image. A correct PNG stays hidden if the tool is titled "Claude Planner". It also stays hidden if the connector has no Verified listing and is a custom connector whose address matches a directory listing.

**If every check passes.** Your organization may not have access to declared icons, or the conversation may not offer them.